Most projects in a tax-preparation app's Claude spend summary have friendly names, but one shows only a raw ID starting with `claude_proj_`. The developer's PHP code fetches names for the same short window as the costs.

Names for `claude_proj_` IDs in Usage and Cost Analytics API project reports (beta header `analytics-usage-cost-2026-08-24`) come from Get Chat Project Usage. That call omits any project with no chat activity between `starting_date` and `ending_date`, which PHP and Java spell `startingDate` and `endingDate`, and C# and Go spell `StartingDate` and `EndingDate`.

Decouple the name lookup from the cost window and widen it. The range can begin as early as January 1, 2026. A wider range can return the name if the project had chat activity outside the original window. IDs that start with `chan_` need Get Project Usage instead.